To show clients how its ad copy has changed over time, a marketing agency wants to run the same brief through four retired Claude models. The developer assumes that retired means gone everywhere. In fact, a retired model may still be available on another cloud platform, and the platform differs by model:

- **Claude Opus 4.1:** Bedrock and Claude Models on Google Cloud (Google managed)
- **Claude Opus 4:** Claude Models on Google Cloud (Google managed)
- **Claude Sonnet 4:** Claude Models on Google Cloud (Google managed)
- **Claude Sonnet 4.5:** Amazon Bedrock (bedrock-runtime)

No single platform carries all four, so the agency needs both Google's managed offering and Bedrock. Each of these platforms sets its own lifecycle dates, which the developer should check before scheduling the comparison. For production copywriting, the latest Claude models are the better default where possible.